**I'm new to the Claude API. Could someone show me a complete command-line request for updating an API key, including how to authenticate?**

Here is Anthropic's curl example for the Update API Key endpoint:

```bash
curl https://api.anthropic.com/v1/organizations/api_keys/$API_KEY_ID \
    -H 'Content-Type: application/json' \
    -H 'anthropic-version: 2026-10-21' \
    -H "Authorization: Bearer $ANTHROPIC_API_KEY" \
    -d '{}'
```

Two shell variables are involved. `$API_KEY_ID` is the ID of the key being updated and goes in the URL. `$ANTHROPIC_API_KEY` is the credential for the request, sent as a Bearer token in the `Authorization` header. The body here is an empty JSON object, `{}`; both body parameters, `name` and `status`, are optional. Put either or both inside the braces to rename the key or change its status.